When a build breaks, Kwame's CI system posts an alert, and he copies the error text into the Claude Code session open in his terminal. He does this many times a week and wishes the failure would arrive in the session without him.

Claude Code Channels do that. A channel pushes events from outside into a session, with Claude running in the CLI on his own machine. Events can come from a chat app like Telegram or Discord, or from a server he runs himself. Channels are best for reacting to external events, and CI failures and chat messages are typical cases.

Setup goes one of two ways: install a channel plugin, or build your own channel. Kwame could install a plugin to bring in chat messages, or build a channel so that his own server forwards the build failures.